**Every Claude model ID on Google Cloud needs the `@` before the date, right? That's how I've always written them.**

No. The `@` form applies only to models earlier than Claude 4.6, and only on Claude Models on Google Cloud (Google managed). There, you take the Claude API ID and swap the hyphen in front of the snapshot date for `@`. Claude Models on Google Cloud (Anthropic managed) accepts the Claude API ID for those earlier models without that change. For Claude Haiku 4.5, the two forms are:

```text
Anthropic managed: claude-haiku-4-5-20251001
Google managed:    claude-haiku-4-5@20251001
```

From Claude 4.6 onward the difference goes away: those models go by their Claude API IDs on both Google Cloud offerings.